Users of a table-reservation concierge on `claude-opus-5-6` complain that the browser sits idle while Claude finishes writing. The delay comes from a default: the tool runner in the Claude Python and TypeScript SDKs runs a turn's calls only once the response has ended.

Early start, available for the browser and computer toolsets (beta), lets a call begin while the response is still streaming. Pass `stream=True` and `run_tools_eagerly=True` to the tool runner, or `stream: true` and `runToolsEagerly: true` in TypeScript. The loop needs adjusting, since each pass over the runner now yields a stream rather than a message.

The trade-off matters for bookings. Once a call has started, it can't be taken back. If the response gets cut off, at `max_tokens` for instance, or the loop exits early, the click on "Reserve" still happens and Claude never reads the result.